**After my script triggers a Claude Code scheduled task through the API, how do I find the run and see what it's doing?**

Read the response body. When a POST to a cloud scheduled task's `/fire` endpoint succeeds, you get JSON that identifies the new session:

```json
{
  "type": "routine_fire",
  "claude_code_session_id": "session_01HJKLMNOPQRSTUVWXYZ",
  "claude_code_session_url": "https://claude.ai/code/session_01HJKLMNOPQRSTUVWXYZ"
}
```

`claude_code_session_id` holds the session's ID, and `claude_code_session_url` is the link to open in a browser. From that page you can watch the run in real time, review its changes, or pick up the conversation manually. Cloud scheduled tasks in Claude Code, formerly called routines, are in research preview, so this response shape may change.